**Q: We want Red Team Access, but I'm worried that aiming high leaves my team with nothing until the whole review finishes. Is it all or nothing?**

No. Anthropic's Cyber Verification Program (CVP) has three access tiers: Defense Access, Red Team Access, and Specialized Access. If your organization applies for Red Team Access or Specialized Access and qualifies for a lower tier, you receive that lower tier while Anthropic reviews the rest of your application.

For example, a penetration testing firm that applies for Red Team Access and qualifies for Defense Access gets Defense Access during the remaining review. The condition is that you do qualify for the lower tier. Only organizations can apply for Red Team or Specialized Access.